**Two AWS accounts on Amazon Bedrock, and AWS may have enabled ZDR on one. Same steps for both?**

No, they follow different paths. Ask your Anthropic account team which accounts already have zero data retention (ZDR), then set up each account that serves Claude to your customers ("end customers").

For the account with ZDR, there's no opt-in. Check which end customers are eligible and move all other traffic to an account without ZDR, since on Bedrock ZDR applies to the whole AWS account. Then continue with the step **Check the models and set the retention mode**.

For the account without it, begin at **Request access in AWS**. An existing link to that account in Anthropic's Verification Portal doesn't let you skip this step.